When opening hours shift, a service is added or a headline needs rewording, the owner of a WeInc-made site makes the update through conversation. The owner describes the change, Claude revises the text within the chat, and publication waits for the owner's go-ahead. That is how editing works in Instant Website by WeInc, the Claude marketplace plugin that builds business websites from a short description.